**Claude for Outlook won't forward an email that only has an inline picture**

*There's no real attachment, just an image in the body. I thought label blocking only affected labeled messages. What's going on?*

Inline images count as attachments here. While your organization blocks at least one Microsoft Purview sensitivity label, which Enterprise plans allow, Claude for Outlook cannot forward an email with any attachment, inline images included. A separate rule governs reading attachments under the same condition: Claude does not read an attached PDF, or an Office file in a current format, when it has a blocked label or a label that Claude cannot read.